# Troubleshooting: Claude Code sign-in fails after an update

These entries are for organizations that administer Claude Code in the terminal from the Enterprise Admin Console, where the sign-in flow isn't `broker`.

**Every prompt is refused with a message that begins `You are not signed in to your organization's gateway`.**
This affects Claude Code 2.1.336 or later when developers sign in to an Amazon Bedrock proxy through your identity provider and the terminal's redirect URI hasn't been registered. Developers are signed in to the organization but can't sign in to the proxy. Register the URI, which ends in `/gateway-sign-in/callback`, and then have developers run `/login` in Claude Code.

**`/login` ends on the identity provider's error page.**
With in-app Workforce Identity sign-in (**Vertex AI** with **Workforce Identity** on the **Connection** page), Claude Code 2.1.345 or later needs the terminal's redirect URI. Developers signed in to the organization can't send prompts until you register it.

**A URI is registered, and you want to confirm its form.**
A provider that also matches the port, such as Okta, needs `http://127.0.0.1:53180/gateway-sign-in/callback` with your own **Redirect port** substituted for `53180`. Where **Redirect host** is `localhost`, the URI uses `localhost` rather than `127.0.0.1`.

**In-app Entra ID sign-in to Microsoft Foundry doesn't complete.**
Check the account and the network. The developer's Microsoft Entra ID account must have access to your Microsoft Foundry resource. The terminal and the browser both need to reach `login.microsoftonline.com`, and if **Entra ID sign-in flow** is `device-code` or empty, the browser needs `microsoft.com` as well.